A grant writer at a community arts nonprofit has to answer a funder's question about how attendance goals changed across three years of annual reports. The reports sit somewhere in the nonprofit's Box account, and he doesn't remember which folder holds them.

The Box connector for Claude handles each step of this job. He can search for the files in Box from within Claude. Once he finds them, he can select them or @-mention them, which gives them to Claude as context for the conversation. He can then put his attendance question to all three reports together, because the connector supports asking questions across documents with Box AI.